**My Claude Code plugin's skill works when I type `/<plugin>:<skill>`, but asking for the same thing in plain words never triggers it. Where do I start looking?**

Since the slash command works, the skill is loading, and the question is why Claude isn't choosing it. Go through three causes in this order:

1. **The skill sets `disable-model-invocation: true`.** Delete that line from any skill you want Claude to invoke on its own.
2. **The description doesn't match how people ask.** Compare the skill's description with the wording of real requests.
3. **The description is truncated.** With many skills installed, Claude Code shortens descriptions to stay within the listing's character budget, and the keywords needed for a match can be lost.